The Message Batches API accepts nearly every feature that the Messages API offers, and most beta features are included. A short list of parameters is excluded: `stream`, `speed`, `fallbacks`, `server_timeout_minutes`, and `max_tokens: 0`. Async tools are another exception, as they are not available to requests that run inside a batch.